The `answers` command of ledger.py, the bookkeeping script of the `/math-proof:siege` skill in Claude Code's math-proof plugin, is the first thing run when a resumed run was interrupted during a wave, the step in which workers answer a round's queries. The skill runs it on that wave's query stems and launches workers only for the queries it does not report as answered. This launch is treated as the wave's first, so the single re-run that every wave gets still comes afterwards. With SCRIPT standing for the ledger.py invocation, the command begins:

```
SCRIPT answers
```